**How to install the `cma-sandboxes` chart on Amazon EKS**

The `cma-sandboxes` Helm chart gives each Claude Managed Agents (beta) session its own sandbox pod on your cluster. A component called the dispatcher creates those pods.

1. **Prepare the cluster.** It needs the Agent Sandbox controller, nodes that run gVisor, and a network plugin that enforces NetworkPolicy.

2. **Prepare your namespace.** Add Restricted Pod Security Standard labels, a Secret that contains the environment ID and the environment key, and the dispatcher's TLS certificate.

3. **Write `cma-values.yaml`.** The install fails if any of these three settings is missing:

```yaml
platform: eks
egress:
  clusterCIDRs:
    - 203.0.113.10/32     # your cluster's Kubernetes API endpoint
  cmaServer:
    public: true          # the Claude API has a public address
```

The `platform` value is `gke`, `eks`, or `generic` for any other cluster. Private ranges are already blocked by the chart, so `egress.clusterCIDRs` lists your other addresses that sandboxes must not reach. Replace the sample address with your own. In some cases `egress.clusterIsPrivate: true` is used in place of that list. The install guide in the `anthropics/anthropic-cli` GitHub repository says when, and it lists further settings that depend on the cluster.

4. **Install the chart.**

```bash
helm install cma \
  oci://us-docker.pkg.dev/anthropic-public-registry/sandboxes/charts/cma-sandboxes \
  --version 0.1.2 \
  --namespace cma \
  -f cma-values.yaml \
  --wait
```

5. **Run the preflight check** that the install guide describes.

On EKS, expect the chart to keep two pods ready for new sessions. These form the warm pool, and two is the default of `sandbox.warmPoolSize`. Google Kubernetes Engine (GKE) is the one platform where the chart doesn't keep this pool.